**Two readers, two excerpts: sizing bash tool output in Python**

Suppose `claude-opus-5-6`, using the Claude API bash tool (`bash_20250124`), requests a search whose output splits into 4,210 lines. The application that ran it has two audiences for the text: its own audit log, and Claude, who reads the `tool_result` block. Each receives a different portion.

```python
import logging

logging.basicConfig(level=logging.INFO, format="%(asctime)s %(message)s")


def execute_and_log(session, command):
    logging.info("command=%r", command)
    output = session.execute_command(command)
    logging.info("output=%r", output[:200])
    return output


def truncate_output(output, max_lines=100):
    lines = output.split("\n")
    if len(lines) > max_lines:
        truncated = "\n".join(lines[:max_lines])
        return f"{truncated}\n\n... Output truncated ({len(lines)} total lines) ..."
    return output
```

Here `session` is the application's persistent bash session, and `execute_command` returns a command's output.

**The log's share** is measured in characters. `execute_and_log` writes a timestamped `command=` record, executes, then writes an `output=` record holding the first 200 characters, while returning the full text to its caller. The default destination is `stderr`; retention requires pointing the records at a file or a logging pipeline.

**Claude's share** is measured in lines. With `max_lines` at 100, the helper keeps lines 1 through 100 and appends `... Output truncated (4210 total lines) ...`. A 60-line output would come back unchanged. Trimming is the application's job, since the API rejects an oversized request and does not shorten tool results; doing it avoids token limit issues.

Neither function removes secrets. Lines that survive truncation can still contain credentials, so a separate redaction step has to strip them, along with other secrets, before the output is returned to Claude.